**Q: Our team has its own list of things every pull request must satisfy. How do we get Claude Code Action to review against that list?**

Use the "Custom PR Review Checklist" workflow from the solutions guide in `anthropics/claude-code-action`. It enforces a team's specific review criteria by placing a structured Markdown checklist in the action's `prompt` input, and it triggers on `pull_request` types `opened` and `synchronize`. The closing lines of the example prompt tell Claude to check whether each item is satisfied, comment on any that need attention, and post a summary comment with the checklist results. A shortened version of the prompt:

```yaml
prompt: |
  Review this PR against our team checklist:

  ## Code Quality
  - [ ] Code follows our style guide

  For each item, check if it's satisfied and comment on any that need attention.
  Post a summary comment with checklist results.
```